Several tools, meaning functions that Claude may ask the application to run, can be declared together in Go and converted in one loop. Each has a name, a description and an input schema, written as an `anthropic.ToolParam`. Because the `Tools` field of the Anthropic Go SDK's `anthropic.MessageNewParams` expects `[]anthropic.ToolUnionParam`, every definition is first wrapped by placing its address in `OfTool`.

```go
// toolParams is a []anthropic.ToolParam
tools := make([]anthropic.ToolUnionParam, len(toolParams))
for i, toolParam := range toolParams {
	tools[i] = anthropic.ToolUnionParam{OfTool: &toolParam}
}

message, err := client.Messages.New(context.TODO(), anthropic.MessageNewParams{
	Model:     anthropic.ModelClaudeOpus5_6,
	MaxTokens: 1024,
	Messages:  messages,
	Tools:     tools,
})
```